Hundreds of tiny mismatches appear when the author of a knitting-pattern assistant on Claude Fable 5.1 runs `prefix_diff.py`, the script that compares two Claude API requests. Line after line reads `changed at char N`, spread over many messages and block types, though no feature edits history on purpose.

This spread is the fingerprint of `reserialized` (kind `blocks_modified`), a break of preserved thinking, which requires everything before a replayed thinking block to stay the same. The history passed through the app's own message classes and returned slightly altered: interior whitespace changed, numbers formatted differently, keys coerced, or text trimmed.

Search the code for `from_dict` and `to_dict`, for JSON re-encoding of the history, and for `.strip()` applied to content. Then remove that round trip. Persist the wire JSON and replay it; never rebuild messages from domain objects.